**Why would grammatical person matter in an Agent Skill's `description`? It sounds like a style nitpick to me.**

It matters because of where the text ends up. The `description` from a Skill's YAML frontmatter is injected into the system prompt, and an inconsistent point of view there can cause discovery problems. Always write it in third person.

For a Skill that works with Excel files, the three options look like this:

- Third person, which is the one to use: "Processes Excel files and generates reports"
- First person, to avoid: "I can help you process Excel files"
- Second person, also to avoid: "You can use this to process Excel files"

If an existing description contains "I" or "you", rewrite it as a plain statement about what the Skill does.